# Design Note: Where a Claude Cowork Drift Report Can Go

A drift report lists the places where shipped screens and open pull requests (PRs) depart from a design system. Claude Cowork can deliver it to four destinations.

**The working folder.** Claude writes the report back to the folder it reads from. This is the folder on your machine that holds production screenshots, PR diffs, the tokens file and the component inventory, and you give Claude access to it in the Claude desktop app.

**The pull request.** With the GitHub connector, Claude reads open PRs that touch UI and posts the report as a review comment.

**The channel.** The optional Slack connector posts the daily drift summary to the design-system channel for triage.

**An artifact.** Drift compounds quietly between sprints. Asking Claude to publish the report as an artifact gives the design-system team one link, which can carry a running tally of high-severity items still open. Re-running the review skill, or scheduling it, refreshes the artifact.

The Figma connector is an input: the published library serves as the source of truth for tokens and components. Each tool needs its own connector, with permissions and access under your control.

## Timing and approval

Drift is cheapest to catch before merge. Ask Claude to set up a scheduled task, or open Scheduled in the sidebar, and have `/drift-review`, a custom skill saved from a successful review, run twice a day. One setup checks PRs labeled "ui" and new screens on weekdays at 10am and 4pm, then drafts a PR comment or #design-system post for your approval. If the task uses a local folder, keep the computer on and awake with the Claude desktop app open.